Changes to a team's false positive filtering rules should be tracked in version control next to the code, and the security team should review and approve those rules. These recommendations concern the file passed through the `false-positive-filtering-instructions` input, such as `.github/false-positive-filtering.txt`. They are the "Version control" and "Team review" items among the best practices documented for the Claude Code Security Reviewer GitHub Action.